**Q: I'm passing several vaults to one Claude Managed Agents session. What happens when two of them match the same server, or when none of them do?**

If more than one vault matches, the first matching vault wins. If an MCP server has no matching credential, the connection is made unauthenticated.

Credentials inside a vault follow three constraints. Each key, such as `mcp_server_url` or `secret_name`, must be unique within its vault. Keys are immutable, so changing one means archiving the credential and recreating it. A vault holds at most 20 credentials.